Priya maintains a support bot that answers from her company's help articles. Each week she reads fifty answers next to the approved ones and ticks them by hand, and she wants a script to do it.

The Claude Cookbook guide "Retrieval augmented generation" (published July 2, 2024) automates this in its end-to-end evaluation. A second model, the judge, compares each Generated Answer with a reference Correct Answer and replies in XML:

```xml
<content>
<explanation>The Generated Answer is correct. ...</explanation>
<is_correct>true</is_correct>
</content>
```

The `<is_correct>` value is `true` or `false`, which gives Priya a verdict she can count. The `<explanation>` tells her why the judge reached it. In the guide's recorded run, Claude 3 Haiku generated the answers and Claude 3.5 Sonnet was the judge, so re-running on current models gives different absolute numbers.